The Bronto connector is a listing in the Claude marketplace that links Claude to Bronto, an observability data platform. Its stated purpose is to let a user query observability data in plain language instead of writing queries by hand. Whatever the user finds can then be turned into three kinds of lasting output: monitors, saved searches and Investigation Reports. The listing's page offers an "Add to Claude" link for installing it.